**Practice problems: fallback credit arithmetic**

Fallback credit (Claude Platform beta, header `fallback-credit-2026-07-01`) lets a retry on a second, fallback model redeem the credit token from a refusal. Cached tokens are then billed as cache reads on the fallback model, not as cache writes.

**Problem 1.** Claude Opus 5.5 refuses a request that read 100,000 tokens from its cache. The retry goes to Claude Opus 4.8, which counts the prompt the same way. On that retry, 5-minute cache writes cost $6.25 per million tokens and cache reads cost $0.50 per million, in USD. What do those tokens cost?

*Answer.* Without the token, they cost $0.625. With it, they cost $0.05, a difference of $0.575. The 5-minute write price is the right baseline, because the credit values the cache at that price. Another fallback model would need its own cache read price.

**Problem 2.** A refused request read 30,000 tokens from its cache, and the retry's prompt is longer than that. Can the credit cover more than 30,000 tokens?

*Answer.* No. The amount is measured on the prompt as the fallback model counts it, and it is capped at what the refused request read from its cache.

**Problem 3.** The fallback model's cache already holds the prompt, and the token is redeemed. How large is the credit?

*Answer.* It can be zero. Redemption doesn't guarantee a positive amount.

**Problem 4.** The retry sends back the partial response from the refusal. How is that text billed?

*Answer.* It is billed as normal input. Continuing still helps control spend, since the fallback model writes only the remainder of the answer and finished server tools aren't billed again.